Diego maintains a shell script that starts the MCP Inspector web client for his team's demos. His workaround is to scrape the launcher's output for the access token, because the Node backend protects its `/api/*` routes with a per-launch session token.

He can drop the scraping. The `MCP_INSPECTOR_API_TOKEN` environment variable pins the backend to a token he already knows, which suits scripted launches:

```bash
MCP_INSPECTOR_API_TOKEN=my-known-token npx @modelcontextprotocol/inspector
```

A teammate suggests `DANGEROUSLY_OMIT_AUTH=true` instead. That setting disables the token check entirely. The check exists because the backend can spawn processes on the machine, so the setting belongs only on a machine where nothing else can reach the port. For Diego's script, the pinned token keeps the check in place.